**Two credentials that get customer-billed requests refused**

A service account that you replaced as operator and that now operates no OAuth app can't bill a customer. Neither can an API key with no service account bound to it. Claude Platform OAuth linked billing (beta), which charges Claude API requests to a customer's linked organization, requires authenticating as the app's operator service account or with a customer's access token. Change the credential on the request. A wrong one is the first cause to rule out when you receive `403 user_profile_not_billable`.